**Which settings can differ between Windows and Mac?**

Ingrid configures two connectors in Claude Desktop on 3P (third-party) for a publishing house: a catalog tool that runs as a local command, and web search. Both need different file paths on the designers' Macs, and she wants to know what she may vary.

In `managedMcpServers`, the `platformOverrides` object holds replacements per operating system (`win32`, `darwin`, `linux`), and the fields allowed in it depend on the kind of entry:

- A local (`stdio`) entry can repeat `command`, `args`, `env`, `envHelper` and `envHelperArgs`.
- A remote or web search entry can repeat `headersHelper` and `headersHelperArgs`, the script that prints auth headers and its arguments.

For the catalog tool, Ingrid repeats `command` under `darwin`. For web search, she repeats `headersHelper` there, which she should do only if the entry itself sets `headersHelper` too. A mistake under any operating system drops the server on all of them.